Months ago, someone on a veterinary-scheduling team pinned exact container versions in the cluster configuration so that nothing would shift unexpectedly. Those pins are now about to be copied forward into an update of the agent server.

In a Kubernetes upgrade of self-hosted Claude Managed Agents, such pins override the intent of the upgrade unless they are changed. After copying the server values file (`cma-server-values.yaml`) and the sandbox values files (such as `cma-values.yaml`) to the new archive, the team searches each copy for three keys:

- `image.tag`
- `image.reference`
- `image.references`

Any that are set must be pointed to the new images, the ones built from the new archive and tagged with its release number. If one is missed, the old images keep running even if Helm reports success, so a clean Helm result doesn't prove that the new release is live.